**Q: What settings does an org need before it can hand out ZDR enrollment links?**

A: Three things. When your end customers apply to Anthropic for zero data retention (ZDR), the organization that creates their user profiles and enrollment links must be on the Claude API, must be set to **Customer use** in the Verification Portal, and must not have HIPAA readiness. In most cases this is the organization that already serves your end customers, so start by checking that one. If none of your organizations meets all three requirements, ask your account team.